**New App or Existing Project: Comparing Two Convex Connector Tools**

The Convex connector in the Claude marketplace brings official Convex guidance for full-stack JavaScript and TypeScript applications into Claude, covering setup, integration and scaling. Two of its tools deal with getting Convex into a codebase, and they differ in the starting point they address.

| | `start_convex_app` | `add_convex_to_existing_project` |
|---|---|---|
| Task | Starting a Convex app | Adding Convex to an existing project |
| First item returned | A scaffold command | Installation instructions |
| Second item returned | Template recommendations | Framework-specific client wiring |
| Third item returned | Setup steps | Authentication guidance |

The `start_convex_app` tool serves a developer who is beginning an app. A scaffold command is a command that generates a project's initial structure, and the tool returns one together with recommended templates and the steps for setup.

A developer whose project is already under way has a different need, which `add_convex_to_existing_project` answers. Its output explains how to install Convex, how to wire up the client for the particular framework, and how to approach authentication. "Framework-specific" means that the client wiring depends on the framework in question rather than being one generic recipe.

Among the listed outputs of these two tools, templates and a scaffold command appear only for `start_convex_app`, while client wiring and authentication guidance appear only for `add_convex_to_existing_project`.